`disableDeploymentModeChooser` is the key that Claude Desktop versions before 4.16336.0 read in place of `deploymentMode`. Later versions still read it, so an existing profile works as before. On a device without a bootstrap server, setting it to `true` in a managed source does what `deploymentMode` `3p` does, tying the app to the managed connection, unless `deploymentMode` is `1p`. On a device with a bootstrap server, the server's response replaces the profile's value, so that device needs `deploymentMode` set to `3p` in the profile.